A game studio's tools programmer, Tomasz, has just set up an empty Bedrock container for an agent's notes and wants to put the first entry into it from Go. He holds the container's ID and nothing else.

In the Anthropic Go SDK, that container is a memory store and each entry is a memory. The beta method `client.Beta.Bedrock.MemoryStores.Memories.New` creates one. It takes a context, the store's ID as a string, and a value of type `anthropic.BetaBedrockMemoryStoreMemoryNewParams`:

```go
// params is an anthropic.BetaBedrockMemoryStoreMemoryNewParams
memory, err := client.Beta.Bedrock.MemoryStores.Memories.New(ctx, memoryStoreID, params)
if err != nil {
	return err
}
```

The call sends `POST /v1/memory_stores/{memory_store_id}/memories`. It returns `(*anthropic.BetaManagedAgentsMemory, error)`, so Tomasz checks `err` first and then works with `memory`, the newly created memory.